**Briefing for an approver: credentials and permissions in an Okta link to the Claude API**

Someone asked to approve an Okta-based connection to the Claude API usually wants to know which credentials exist and who configures what.

**Two tokens are involved.** Under Workload Identity Federation, Okta issues a signed JSON Web Token (JWT) to a service application through the OAuth 2.0 `client_credentials` grant. The workload trades that JWT with Anthropic for a short-lived access token. It therefore needs to reach both Okta's `/v1/token` endpoint and `api.anthropic.com`.

**A shared secret is avoidable.** With **Public key / Private key** (`private_key_jwt`) client authentication, Okta holds the workload's registered public JWK and no shared secret is stored. A client secret remains an option where the environment can keep it securely.

**DPoP may come up.** To run Anthropic's example, engineers might have to disable the Demonstrating Proof of Possession (DPoP) requirement on the Okta application. Production still has to satisfy the organization's security requirements.

**The federation rule sets the terms.** This Anthropic resource maps matching Okta tokens to a service account. The example rule `okta-pipeline` names its issuer in `issuer_id` (`fdis_...`) and a workspace in `workspace_id` (`wrkspc_...`), targets `{"type": "service_account", "service_account_id": "svac_..."}`, and sets `"oauth_scope": "workspace:developer"` and `"token_lifetime_seconds": 600`.

**Setup needs permission.** Whoever does the Anthropic configuration must be allowed to create service accounts, federation issuers and federation rules in the Claude Console for the Anthropic organization. The issuer and rule values under review are identical whether they are typed into the Console wizard or sent to the Admin API.